# Test cases for errored plugin scans (Python)

Automation built on the Claude Platform Plugins API should have tests for the `errored` state of a version's `content_scan` object. This helper maps such a scan to an action name of our own choosing.

```python
ACTIONS = {
    "scan_invalid_archive": "fix_archive",
    "scan_did_not_finish": "get_new_scan",
    "scan_unavailable": "check_unavailable_result",
    None: "compliance_configuration",
}

def errored_action(scan, earlier_errored_scan_of_same_files=None):
    if scan["status"] != "errored":
        raise ValueError("not an errored scan")
    earlier = earlier_errored_scan_of_same_files
    if earlier is not None and earlier["reason"] == scan["reason"]:
        return "contact_support"
    reason = scan["reason"]
    if reason is not None:
        reason = reason.replace("-", "_")
    return ACTIONS[reason]
```

**Status comes first.** A `completed` scan must raise. On an errored scan, `reason` says why the scan errored and is not a concern found in the files. Fixtures for errored scans should omit `assessment`, because the real object has none.

**Bad archive.** `scan_invalid_archive` must return `fix_archive`, never `get_new_scan`. The scan refused the archive or could not process it, so the files' contents were never checked, and running the scan again does not help.

**Unfinished versus unavailable.** `scan_did_not_finish` covers a scan that did not finish or whose result is no longer available, and it calls for a new scan. `scan_unavailable` means the scan could not run or its result is unavailable at the moment, and that must be checked before anything else.

**Beta spelling.** Requests that send the `ce-plugins-2026-09-01` beta receive these values with hyphens in place of underscores. `scan-invalid-archive` must give the same action as `scan_invalid_archive`.

**Repeat errors.** When a new scan of the same files ends `errored` with an unchanged `reason`, the result must be `contact_support`, and those files are not uploaded again. The second argument is for a separate, earlier scan, not an earlier read of the same scan.